**Q: I haven't set an allowlist on the TypeScript MCP server for Claude Managed Agents. I assume that means whatever string the model passes as an ID goes straight to the API?**

It doesn't. The server in anthropics/claude-quickstarts matches every ID against the forms `agent_…`, `sesn_…` and `sevt_…` before it reaches the API, and this layer is independent of the `ALLOWED_AGENT_IDS` allowlist. The caller of the tools is a model, and the match means that a model-supplied string never becomes a URL path segment unchecked. The match concerns the form of the ID only. With no allowlist, the caller can still reach every agent and every session in the workspace that the server's credentials can see.